Mei, a third-year economics student, has a notes file full of copied prompts and tricks from social media. Some of them stopped being useful when she switched apps, and she is tired of rebuilding the collection every term.

AI Fluency for Students, a course on Claude Academy, takes a different approach from her notes file. It does not focus on temporary tips, prompts or specific tools. It teaches enduring principles that help a student make thoughtful decisions about when to use AI and how to use it.

That focus suits Mei because her problem is advice that expires. She should not expect a fresh list of prompts to copy. The course is the right choice if she wants principles to guide her own decisions, and its first lesson, "Welcome to AI Fluency for students," introduces this approach.